The orchestrator pattern in Managed Agents pairs a frontier model that plans and synthesizes with cheap workers that read raw material in parallel threads. Its saving comes from moving a large volume of reading to the cheaper rate. On narrow questions the split does not pay off, because there is too little reading to shift from frontier pricing to worker pricing.